**Auto mode changes in Claude Code 2.1.236: `Monitor` rules and git status**

Auto mode in Claude Code received two related improvements in version 2.1.236. While auto mode is active, `Monitor` allow rules are set aside, so Monitor commands are reviewed the same way Bash commands are. Separately, auto mode's git status check can no longer be fooled into reporting a clean tree by this repository setting:

```
status.showUntrackedFiles=no
```